**The memory tool on the ordinary Messages call**

The Claude API memory tool, which gives Claude files that persist between sessions, is accepted by the non-beta Python method `client.messages.create` with no beta header:

```python
client = anthropic.Anthropic()

message = client.messages.create(
    model="claude-opus-5-6",
    max_tokens=2048,
    messages=[{"role": "user", "content": "Draft a reply to this ticket."}],
    tools=[{"type": "memory_20250818", "name": "memory"}],
)
```

One detail can mislead: the SDK's memory helper classes and its tool runner, which drive the tool-use loop for you, sit in the beta namespace. Their location does not place a header requirement on the tool.